**Finance plugin, knowledge-work-plugins: I'm limited to the servers that ship in its config, correct?**

No. In Anthropic's knowledge-work-plugins repository, the finance plugin's `.mcp.json` file pre-configures specific MCP servers, but any MCP server in the same category works. The plugin describes its workflows by category of tool, such as data warehouse or chat, and refers to each category with a placeholder such as `~~data warehouse` or `~~chat`. The entries in `.mcp.json` are servers that have been set up in advance for those categories, and they are not the only ones allowed. The condition is that the tool you want has an MCP server and belongs to the category. A warehouse that is absent from `.mcp.json` can therefore stand behind `~~data warehouse` if it has an MCP server.